Members' roles, emails, and names are a conditional part of Terraform state for an Anthropic organization. They are stored, in plain text, when the configuration uses one of two data sources in the beta Anthropic Terraform provider. To check whether your state holds this member information, search the configuration for `anthropic_organization_user` and `anthropic_organization_users`, because a use of either data source is what puts it there.